**Aren't all of Anthropic's built-in tools behind `client.Beta`?** *My recollection is that things like code execution and the advisor tool both need the beta client in Go. I'm about to route everything there.*

Those two tools sit on different sides of the Anthropic Go SDK. The code execution tool `CodeExecutionTool20260521Param` is non-beta, and it goes on the regular `client.Messages.New` call. The advisor tool is the beta one: its struct is `BetaAdvisorTool20260301Param`, it belongs to the beta namespace, and a request that uses it goes through `client.Beta.Messages.New`.

| Tool | Struct | Method |
|---|---|---|
| Code execution | `CodeExecutionTool20260521Param` | `client.Messages.New` |
| Advisor (beta) | `BetaAdvisorTool20260301Param` | `client.Beta.Messages.New` |